When a developer leaves an organization that routes Claude Code through an LLM gateway, offboarding can come down to revoking a single credential. The same arrangement lets the gateway attribute usage to the individual who generated it. Both results come from one rollout step: the admin issues every developer a gateway credential of their own, which the developer holds instead of the provider key kept on the server.